Months after a speed project on a restaurant's phone-order summarizer, a new hire wants to know what was never tested on its Claude API calls and whether another round would pay off.

The report of a measured latency search, the staged comparison of many changes on an eval, is built to answer that. It lists three kinds of gap: the levers not tried, the configurations not run (a configuration being one mix of model, effort and thinking), and the combinations not crossed (sets of changes switched on together). Each entry carries its expected size and the cost to test it. The list appears however the search ended, whether the plan finished, the target was met, the budget or time ran down to what was held back, or someone called a stop. The new hire can weigh each expected gain against its price.